**Seven stubs across four acts**

Seven code stubs are spread over four of six acts. TODOs 1 and 2 belong to "Say hello" (Act 1). TODOs 3 and 4 sit in `src/lib/provision.ts` for "Staff the desk" (Act 2). "One company, done properly" (Act 3) uses `src/lib/analysis.ts` for TODO 5 and `src/lib/sessions.ts` for TODO 6. TODO 7, in `src/lib/orchestrator.ts`, goes with "Talk to the head of research" (Act 5). Two acts are stub-free: "The desk's training manual" (Act 4), where the skill is edited and a version published, and "The standing desk" (Act 6). This is the layout of Anthropic's Research Desk workshop for Claude Managed Agents.